Members of a coworking space ask its assistant about house rules. Someone asks whether guests are allowed, and the quoted evidence is the entire handbook page, covering printing and kitchen etiquette too.

On the Claude Messages API, citations to a `search_result` block cover whole text blocks of its `content` array. A page sent as one block comes back in full as `cited_text` every time. Breaking long content into logical blocks gives Claude finer citation boundaries:

```json
{
  "type": "search_result",
  "source": "https://cowork.example.com/rules",
  "title": "House Rules",
  "content": [
    { "type": "text", "text": "Printing: 50 pages per month are included." },
    { "type": "text", "text": "Guests: Each member may bring one guest per day." },
    { "type": "text", "text": "Kitchen: Label your food." }
  ],
  "citations": { "enabled": true }
}
```

A citation of the guest rule now has `start_block_index` 1 and `end_block_index` 2, and its `cited_text` is exactly that block's text.